A newsroom's tools editor once gave one Slack room a custom option for Claude and now wants that room to follow the wider default again, leaving its other choices alone. Update Slack Channel in Anthropic's beta Organization API changes the Claude Tag settings that a channel stores:

```
POST /v1/organizations/claude_tag/slack_channels/{id}
```

Because the update is partial, she sends only the setting in question. Anything she omits stays as it was. Sending that setting as null clears it, and the channel then inherits the value. Should she change several settings at once and one value is refused, none of the settings in that request is stored. The same call does not work on a group direct message, which takes no settings and returns 400.